**How the Claude Security plugin for Claude Code divides its work**

Claude Security came to Claude Code as a beta plugin, as Anthropic announced on Jul 22, 2026 in the changelog entry "Vulnerability scanning in Claude Code". The entry summed up the plugin's job as finding and verifying vulnerabilities and then drafting patches that the user applies. That job breaks into stages, and different parties handle different stages.

The first stage is mapping: the plugin maps the repository, the project's collection of code. In the second stage it sends agents to look for vulnerabilities. What those agents report are called findings. The third stage is verification, and it goes to other agents. Separate agents verify each finding, so the searching and the checking are done by different agents.

A further stage concerns repair. The plugin is able to draft fixes, and it delivers them in the form of patch files, which hold proposed changes to the code. At this point the work passes to a person, because the user reviews the patch files and applies them.

In summary, the plugin maps, one set of agents searches, separate agents verify, the plugin can draft fixes, and the user reviews and applies. Running this process has a cost to keep in mind, since each scan is counted toward the user's usage.